One automated test at a furniture-design firm began failing in January 2027. It belongs to an internal tool that pulls members' preferences from Claude's Compliance API, and it asserts that saved instructions come back for every member who had them the month before.

The tool's code is probably sound, and the assertion is what has gone stale. On January 5, 2027, the user preferences endpoint of the Compliance API started to withhold the saved instructions of some members. The endpoint was in beta when this happened. The change concerned some members, not all of them, so a mixed result is consistent with it. The developer should drop the assumption that the endpoint returns every member's saved instructions. Where instructions are absent, the tool should allow that they were withheld and should not report that the member never saved any.